**Questions and answers: email and calendar behavior in Claude's Microsoft 365 connector**

**Which permissions does the connector request just for basic access?**
During authentication with a work or school account it asks for `User.Read` (sign in and read user profile), `openid` (sign in with organizational account), `offline_access` (maintain access to data), `email` (view email address), and `profile` (view basic profile information).

**Which permissions let Claude read Outlook mail?**
Among those requested are `Mail.Read` for the messages themselves, `Mail.ReadBasic` for metadata such as sender, subject, and date, and `Mail.Read.Shared` for emails in mailboxes the user has access to.

**Once write tools are enabled, is mail sent by Claude marked in any way?**
Yes. Write tools are the tools that let Claude send, create, or update content, and every email Claude sends with them includes an attribution header identifying it as agent-initiated.

**Is other content tagged the same way?**
No. File writes, calendar writes, and Teams messages aren't currently tagged.

**Can Claude create or move a meeting without attendees hearing about it?**
No. Whenever Claude creates or updates a calendar event, Microsoft 365 automatically sends the attendees an invitation or an update notice.

**Can Claude send a message with an attachment, or at least save it as a draft?**
Neither works. Attachments are unsupported in write tools, so a message that has one is rejected when sending, when forwarding, and when drafting.

**Is there a cap on write activity?**
Yes. Per-user limits apply to the number of writes, sends, and recipients.